**`api.anthropic.com` and web fetch in Code sessions**

`api.anthropic.com` matters to Claude for Government on older desktop versions. In Claude Desktop releases earlier than 1.37937.0, the web fetch tool in Code sessions (the software development mode of the app) first sends the hostname of the requested page to `api.anthropic.com`. Where the network blocks that host, the fetch fails.